**The migration Job after a Helm timeout**

The migration Job applies the database schema change for self-hosted Claude Managed Agents on Kubernetes, and it carries on after `helm upgrade` times out. The migration is safe to repeat, but another `helm upgrade` restarts any index build that hasn't finished. Inspect the Job first, with `$server` set to the name of the server's Deployment:

```bash
kubectl -n cma-server logs job/$server-migrate
kubectl -n cma-server get job $server-migrate
```

A log without problems may mean that a large database needs longer. Let the Job complete before you upgrade again.